**Q: What do the saved lead criteria look like in the speed-to-lead skill of Anthropic's Small Business plugin?**

They follow a template with a Built line (date plus counts of closed-won deals and customers), an Updated line saying what changed, and four sections:

```
## Qualification criteria — <owner or business>
Built:   <date>  ·  From: <n> closed-won deals, <n> customers
Updated: <date> — <what changed>

Takes on:
  Services:  <list>
  Customer:  <type and size>
  Geography: <radius or area>
  Deal size: <floor, if any>

Does not take on:
  <list — this matters as much as the positive criteria>

Hot signals, beyond the defaults:
  <owner-specific — e.g. "any mention of the Riverside district">

Refer out to:
  <names or firms for common out-of-scope requests>
```

According to the skill, the "does not take on" and "refer out" sections do most of the work, because they turn a dead-end inquiry into a thirty-second answer that builds reputation.